**Taking someone out of a Claude Enterprise group**

When a person should no longer belong to a group in a Claude Enterprise organization, the place to make the change depends on where the group came from. If the identity provider provisioned it (a `scim` group), edit the membership in the identity provider. Otherwise the Admin API handles the removal, using the group's ID and the person's user ID. The request to send is `DELETE /v1/organizations/rbac_groups/{rbac_group_id}/members/{user_id}`, authenticated with a key that holds `write:rbac_groups`.